**Q: What is Caylent's ACE, and when did it start?**

ACE is Caylent's Anthropic Consulting and Engineering practice, which the company launched in April 2026. Anthropic's case study on Caylent calls it the company's newest practice and describes it as Claude-powered from day one. The launch advanced Caylent's role as a Preferred Services Partner in the Claude Partner Network. That status is separate from the company's standing with Amazon Web Services, where it is an AWS Premier Tier Services Partner. Randall Hunt, Caylent's Chief Technology Officer, refers to ACE as "our Anthropic consulting division."